Diego maintains the files that define his company's cloud setup, and a misconfiguration in them is causing a compliance check to fail. He would like help writing the correction, but he wants it to go up for review only when he decides it should.

The Fix Test skill in the Vanta plugin for Claude matches that wish. It writes targeted infrastructure-as-code (IaC) remediation, that is, a fix to the code that defines the infrastructure, and it writes this against the user's local code. It then opens a pull request, a proposed code change for review, when the user is ready. The timing of the pull request therefore follows Diego's readiness.

After installing the plugin, he asks in plain language. The listing's example for this kind of job is "Draft a PR to fix my infrastructure misconfigurations within this repo".